The demo went well: a ski resort's lift-status and lesson-booking agent handled every test message in the browser. Now the mobile team wants it behind the app's chat button by Friday, and the developer worries that the whole configuration must be rebuilt in the backend.

An agent built in the Claude Console for Claude Managed Agents (beta) moves into a code base with two identifiers. The developer copies the agent ID and the environment ID from Console, then references both in code when creating sessions. In Python, that looks like this:

```python
session = client.beta.sessions.create(
    agent="agent_01J8XkN5uT3vHpLqRfWdY2",
    environment_id="env_01K2mPsT7hNwR4jXuLvCqD8",
    title="My first session",
)
```

The IDs shown are examples, and the resort's own values from Console replace them. The agent ID alone is only half of what to copy; the environment ID comes along too.